A teacher asking what happens to personal data and pupils' information when curriculum resources are connected to Claude gets this answer from one provider: "Oak does not store your personal data or your pupils' information through this connection." The provider is Oak National Academy, and the sentence comes from the listing for its connector in the Claude marketplace.